**Reading `usage.iterations` instead of the top-level counts**

`usage.iterations` reports the summarization call of on-demand compaction as its `compaction` entry. On-demand compaction is the beta Claude API feature (header `compact-2026-09-04`) that returns a summary block when a request includes the `compaction` parameter. Such a response contains no reply from Claude, so its top-level `input_tokens` and `output_tokens` are both zero. A correct count of what a conversation consumed adds up the entries of `usage.iterations`. A sum of the top-level fields comes out too low.